Some workloads still benefit most from frontier intelligence, while others are ready to run faster and at lower cost. Telling the two apart, and deciding which tasks go to Claude Opus 5.5 and which to Claude Sonnet 5.5, is a subject Anthropic's research team takes up alongside its account of how both models were built and what testing showed. The researchers present this in the on-demand webinar "Building with the Claude 5.5 Family."